**Can one Claude Enterprise member hold two organization roles?**

*I assumed `role` would be a list, so someone could be an owner and a membership admin at once. The Admin API gives me a single string. Am I missing a field?*

Nothing is missing. A Claude Enterprise member has exactly one organization role, and Admin API reads report it as one of five values:

- `user`: a standard member.
- `managed`: someone whose permissions come from the custom roles attached to their groups.
- `owner`: an owner of the organization.
- `membership_admin`: someone who can manage the organization's members.
- `primary_owner`: the primary owner, of which the organization has exactly one.

Custom roles are a different concept from this field. They are attached to groups, and they supply a `managed` member's permissions.